**Checking a `parentSettingsBehavior` fix in WSL**

Setting `parentSettingsBehavior` to `"merge"` in the Claude Code managed settings of a WSL (Windows Subsystem for Linux) distribution is the fix when those settings replace the Claude Desktop policy. To check that it worked, have the user start a new session. Claude Desktop 18.19841.0 or later asks Claude Code whether it applies the policy values each time Claude Code starts in WSL.

```json
{
  "parentSettingsBehavior": "merge"
}
```